Update External Storage is a beta organization endpoint of the Claude API. It changes the display name of an External Storage, which is a storage bucket in the organization's own cloud account that Anthropic writes inference data to. A call either gives the storage a new name or clears the name it has. The method is POST, and the storage is identified in the path:

```
POST /v1/organizations/external_storage/{external_storage_id}
```